A practicing cardiologist built pre-visit and post-visit clinical workflow tools and used Claude in two ways: as a partner in writing the code and as the AI built into the tools. The work produced a working patient follow-up platform in 7 days. This account comes from the Code with Claude session on claude.com about PostVisit AI.